**How to finish a Privacy Impact Assessment with the pia-generation skill**

These steps cover the closing work on a Privacy Impact Assessment (PIA) drafted with the pia-generation skill from the privacy-legal plugin in Anthropic's claude-for-legal repository.

**Step 1: Confirm the parts are present.** If the default template is in use, the draft has an executive summary and seven numbered sections: description of processing, lawful basis, data flow, privacy policy consistency, risks and mitigations, data subject rights, and recommendation.

**Step 2: Compare the feature with the privacy policy.** The skill says every PIA should be cross-checked against the policy commitments stored in the plugin's config CLAUDE.md. It lists three common kinds of drift. The policy says "we collect X, Y, Z" and the feature collects W. The policy says "we don't sell data" and the feature shares with an ad partner, which might be a CCPA sale. The policy sets retention at "as long as your account is active" and the feature keeps data post-deletion. Flag every mismatch, because either the policy or the processing has to change before launch.

**Step 3: Complete the recommendation.** The default template offers four outcomes, with conditions and a sign-off beneath them.

```markdown
[APPROVED / APPROVED WITH CONDITIONS / CHANGES REQUIRED / NOT APPROVED]

**Conditions (if any):**
- [ ] [specific thing that has to happen before launch]

**Sign-off:** [name, date]
```

**Step 4: Hand off.** Give the product team a conditions list with owners and deadlines. The skill rejects "improve security" and prefers wording like "add audit logging to the admin panel's location lookup, owner: [eng lead], before launch." Pass any policy inconsistency to the reg-gap-analysis skill, which tracks the policy update. Route the PIA to whoever the config CLAUDE.md says approves PIAs.